A security team that needs an automatic inventory of its Claude agents, Model Context Protocol (MCP) servers, connected resources, and non-human identities can get one from an integration built on the Claude Compliance API. The inventory covers all of these, with relationships and security posture mapped as soon as a session starts. The platform that provides it is Zenity. In a Claude Enterprise organization, the Primary Owner must first enable the Compliance API, since no other role can.